**Session resource endpoints in Managed Agents**

Add, List, Get, Update and Delete Session Resource are five operations in the Claude Managed Agents beta Sessions API. The first two act on the session's `resources` collection path. The other three act on one resource identified by `{resource_id}`, and the update operation uses `POST`.

```
POST   /v1/sessions/{session_id}/resources                 Add Session Resource
GET    /v1/sessions/{session_id}/resources                 List Session Resources
GET    /v1/sessions/{session_id}/resources/{resource_id}   Get Session Resource
POST   /v1/sessions/{session_id}/resources/{resource_id}   Update Session Resource
DELETE /v1/sessions/{session_id}/resources/{resource_id}   Delete Session Resource
```